**ZDR and Claude PDF support: eligible or not?**

Eligible, with an exception. ZDR stands for zero data retention, and Claude's PDF support, the feature that lets you send a PDF to Claude in a Messages API `document` content block and ask about its text, images, charts, and tables, is ZDR-eligible.

The exception concerns the model: restrictions apply to Covered Models. Eligibility of the PDF feature therefore doesn't settle the question for every model. If the model you send PDFs to is one of the Covered Models, look up the restrictions on it before assuming ZDR applies to those requests.